# Troubleshooting: `400` errors after HIPAA readiness is enabled for a Claude API organization

**What you see.** A workload that has nothing to do with protected health information (PHI) begins receiving `400` errors from the Claude API, and it runs in an organization that has HIPAA readiness.

**Likely cause.** HIPAA readiness is Anthropic's arrangement for handling PHI with safeguards, and it is enforced across the whole organization. A workload in that organization is subject to enforcement whether or not it needs HIPAA coverage, and some requests that use a feature that isn't HIPAA eligible are rejected. For example, a request from a HIPAA-enabled organization that sends the `thinking-display-titles-2026-12-01` beta header for thinking titles returns a `400` error.

**How to confirm.** Ask an organization admin whether HIPAA readiness was turned on. Admins of eligible organizations enable it themselves in the Claude Console, by reviewing and executing Anthropic's standard business associate agreement (BAA) on the Data privacy page (`platform.claude.com/data-controls/privacy`). Organizations that need a negotiated BAA go through the Anthropic sales team. Then check whether the failing request uses an ineligible feature.

**Resolution.** Move workloads that do not require HIPAA readiness into a separate organization. One organization cannot serve both kinds of workload.

**What the absence of an error does not prove.** Some ineligible features are not blocked. Requests that include the browser use tool, for instance, go through although the tool is not covered. A feature that is not HIPAA eligible stays outside HIPAA readiness even when the call succeeds, so PHI must not be sent through it.